Turning a GitHub repo or a pasted URL into a fully branded documentation site, with Claude doing the generation, is the job of a product featured at Code with Claude. From the user's side there are two ways in: connect the repository, or paste the link. The session that describes this documentation generator carries the title "Designing multi-agent systems: when to split, when to sandbox, what to ship".